Nine columns describe a workplan item when a post-closing integration tracker is exported to CSV: id, phase, description, owner, workstream, priority, deadline, status and blocker. Consent and contract rows use different column sets, and a `section` column tells a reader which kind of item a given row holds. Each item occupies a single row. This layout is defined by Mode 5 (`--export`) of the integration-management skill in Anthropic's corporate-legal plugin, part of the claude-for-legal repository.